Months ago, a game studio archived the label it had used for a shelved title. Now the title is back in production, and Keiko, the studio's tools engineer, sends the same label again, assuming that adding it will bring it back to life.

It will not. She is calling Add Project Tag Value from the beta Claude API organization reference, which puts a value on a project tag key's list:

```
POST /v1/organizations/apps/project_tag_keys/{project_tag_key_id}/values
```

When the value is already on that key's list, the endpoint returns it unchanged. An archived value is no exception: it comes back still archived. Getting the value back in the response therefore does not tell Keiko that it is active. She has to check the `archived_at` field in the response to learn whether the label she just sent is an archived one.